Every night, a podcast directory sends thousands of episode descriptions to Claude for tagging. The job shares a Python process with a user-facing search assistant, and the tagging calls drown out the assistant's calls in the team's monitoring view. An engineer has started writing a filter to discard the noise after the fact.

The Anthropic Python SDK lets one client opt out of OpenTelemetry tracing. Creating a client with `Anthropic(open_telemetry=False)` turns off spans, the records of traced calls, for that client. Because the setting is made per client, the tagging job can get its own quiet client while the assistant keeps a plain `Anthropic()` client, which emits spans once a tracer provider is registered with `trace.set_tracer_provider(provider)`.

```python
from anthropic import Anthropic

client = Anthropic()                            # search assistant
quiet_client = Anthropic(open_telemetry=False)  # nightly tagging

message = quiet_client.messages.create(
    model="claude-opus-5-6",
    max_tokens=1024,
    messages=[{"role": "user", "content": "Tag this episode: a history of jazz"}],
)
```